**Q: One of our researchers got a Windows prompt for administrator approval from the Claude Science desktop app. She doesn't have admin rights and only writes Python and R. Is the approval required for that?**

A: It isn't, because Python and R cells work without it. In the Claude Science desktop app on Windows, the request for administrator approval appears once and is optional. Granting it lets Command Prompt scripts and git run inside cells, and lets PowerShell cells change folders. It matters only to members who need those abilities.

Separately from the prompt, access to the standalone desktop app ended on December 16, 2026 (January 8, 2027 for Enterprise). Claude Science is now in Claude, and she can add her saved work at claude.ai/move-claude-science.